At a genealogy research site, an engineer blanked out an option, expecting the family-tree assistant to lose one of its ways of handing work to other agents. The option came back enabled.

The assistant runs on Claude Managed Agents (beta header `managed-agents-2026-04-01`), and the engineer had sent `"workflows": null` in a `multiagent_20261001` block. Inside the `multiagent` block, `null` means "restore this setting's default". With this type, dynamic workflows are on unless disabled, so the update switches them on. This Python call enables them:

```python
client.beta.agents.update(
    agent.id,
    multiagent={"type": "multiagent_20261001", "workflows": None},
)
```

To get the opposite result, the engineer sends the setting with a new type, replacing `None` with `{"type": "disabled"}`. A setting sent with a new `type` replaces the stored setting, and any fields that it omits take their defaults.